**Reusing an upload across Messages requests**

To avoid sending the same content with every Messages API request, upload it once and point to it afterward. The pointer goes in an `image`, `document` or `container_upload` block, provided the model supports that file type. Every model has access to the feature behind this, the Files API, and the pointer is the `file_id` received at upload.